The SandboxAQ plugin for Claude opens SandboxAQ's Large Quantitative Models (LQMs) to use through large language models. LQMs are described on the plugin's Claude marketplace page as a combination of physics-based simulation and machine learning. That page states, "Now, LQMs are accessible through large language models." It goes on to claim that researchers can reach frontier scientific AI using natural language, and that doing so shortens the path from hypothesis to breakthrough.